**Other AWS accounts**, a field on the Define key usage permissions step of the AWS KMS Create key wizard, is left blank for a Claude customer-managed encryption keys (CMEK) key. The same goes for the key users and key administrators lists. The CMEK key policy already grants the needed access, and it replaces the wizard's entire policy at the Edit key policy step.